**Do I have to switch on versioning or take my own snapshots before letting a Claude agent loose on a memory store?**

There is nothing for you to snapshot. In Claude Managed Agents, each mutation to a memory (one text file inside a memory store) creates a memory version, an immutable snapshot with an ID that starts with `memver_`. Creating, modifying and deleting a memory all produce one.

Those snapshots exist for audit and rollback: you can see what changed, and you can look at what a memory held at an earlier point. They accumulate for the lifetime of the parent memory, so a file that is edited often builds up a long history. Memory stores are in public beta under the `agent-memory-2026-07-22` header, which the SDK adds to memory store calls for you.